Where your certificate authority (CA) came from decides how you check the new server certificate on a Docker Compose Claude Enterprise MCP tunnel. Either way, a result other than `OK` rules out revoking anything. If you supplied the CA and key, pipe the certificate in from the folder containing the new `ca.crt`, on the host that ran setup (`/path/to/mcp-tunnel` stands for the deployment directory):

```bash
sudo cat /path/to/mcp-tunnel/data/tls.crt | openssl verify -no-CApath -no-CAstore -CAfile ca.crt
```

If setup generated the CA, work from the deployment directory and verify against `data/ca.crt`:

```bash
sudo openssl verify -no-CApath -no-CAstore -CAfile data/ca.crt data/tls.crt
```